**Which URI failed? Reading an MCP not-found error**

Suppose a client asks an MCP server for `file:///nonexistent.txt`, and no resource (server-exposed data identified by URI) exists there. The server replies with a JSON-RPC error such as this example from the 2026-07-28 Model Context Protocol specification:

```json
{"jsonrpc": "2.0", "id": 5, "error": {"code": -32602, "message": "Resource not found", "data": {"uri": "file:///nonexistent.txt"}}}
```

Code `-32602` is the required one for a missing resource. To see which address couldn't be found, the client looks inside the error's `data` object, where this response places it at `error.data.uri`.